`otlpTracesEnabled` ("Export traces", since version 1.22209.0) has the final say over tracing in Claude Desktop on 3P, the third-party deployment of the app. Once `otlpEndpoint` is set, this managed-configuration key alone determines whether tasks and Code sessions export OpenTelemetry traces. If it is unset or `false`, traces stay off, even when a user's Claude Code settings, a project's Claude Code settings or managed settings turn tracing on.